An advisor consultation in Claude Managed Agents (beta) emits no `agent.tool_use` event and no `agent.thread_message_sent` event. The advice arrives at the primary thread as `agent.thread_message_received`, and that delivery is not guaranteed to precede the advisor thread's `session.thread_status_idle` or `session.thread_status_terminated` events. A client should not read either status as proof that the advice has already been delivered.